In Claude for Manufacturing, the `customer-inquiry-intake` skill keeps constraint violations on a list of their own. A constraint violation is a point where the customer's request falls outside what the plant can build, such as a tolerance tighter than its demonstrated capability. A `bid` recommendation is allowed to carry such violations. The skill treats that outcome as a bid with reasoning, and it does not count as a third kind of recommendation next to `bid` and `no_bid`.